A moving company's quoting agent looks at room photos and calls inventory tools. Its developer has just shrunk the photos and hidden seldom-used tools behind a search step, and wants proof that the bill fell, not merely the token count.

Token-trimming levers on Claude Platform interact with the prompt cache and with one another, so the measure that counts is net effect. After each change, cache diagnostics confirms whether the cached prefix, the unchanged start of the request that is read cheaply, still survives.

Trimming can pay alongside caching. On an earlier model with caching on, Anthropic found that image resizing and tool search further lowered the cost of an issue-triage agent in two runs: one over 20 real bug reports with screenshots, and a longer variant of the same job with 2.6 times the tokens.